**Q: I run the Python Agent SDK on Linux and set `user="agent"`. I assumed Claude Code would get that account's home directory and groups, but `HOME` hasn't changed. Is this a bug?**

That is the expected behavior. On POSIX platforms, the `user` option of `ClaudeAgentOptions` picks the OS user account that the Claude Code subprocess runs as. The groups and the environment still come from the parent process, and `HOME` is part of that environment. The working directory is whatever `cwd` specifies.

```python
from claude_agent_sdk import ClaudeAgentOptions

options = ClaudeAgentOptions(user="agent", cwd="/srv/project")
```

With these options, the subprocess runs as `agent` in `/srv/project`, with your Python process's groups and environment variables. The option takes a string and defaults to `None`.